`match` is a nested, read-only attribute on items of the `anthropic_federation_rules` data source in the Anthropic Terraform provider. It holds the conditions that the verified JWT (JSON Web Token) must satisfy for the federation rule to apply. Four matcher fields sit inside it: `audience`, `claims`, `condition` and `subject_prefix`. All of the matcher fields that are populated must pass.